**`report.html` stays in place when more views are requested**

`report.html` is the HTML report of a `/claude-api hillclimb` flow, and it is never swapped out for a custom view. When a user asks for something it does not show, the claude-api skill builds an additional page next to it. With the lite report, such requests might be for a chart, the diff on the page, or a dashboard. The skill's report schema covers how to build these under the heading "Pages beyond `report.html`". They are made on request and are not offered unprompted.